**Q: I've used plenty of review tools over the years. What does the reviewing agent in the Feature Dev plugin look for, and how does it report what it finds?**

The agent is called code-reviewer, and according to the Feature Dev listing in the Claude marketplace it catches three kinds of problems: bugs, security issues and convention violations. Its findings are confidence-scored, meaning that they come with a confidence score attached. It is one of three specialized agents in the plugin, the others being code-explorer, which studies existing patterns, and code-architect, which proposes implementation approaches. Feature Dev's workflow includes quality reviews before and after implementation, and quality review is the sixth of its seven phases.